**No diff after `git checkout`. Bug?**

*Claude Code PostToolUse hook, Bash tool. Files clearly changed, `bashEditDiff` has no diffs.*

It's expected. `tool_response.bashEditDiff`, which reports files a Bash command changed in a Git repository, has three boolean flags that qualify the result:

- `skipped` is set for a Git command that moves the working tree, such as `git checkout` or `git stash`. Claude Code takes no diff in that case, which is what you hit.
- `unavailable` is set when the diff is incomplete or couldn't be taken.
- `shared` is set when another Bash tool call, a subagent's for example, ran in the same repository at the same time, so some listed changes may belong to that command.

The field requires Claude Code v2.1.269 or later and is a best-effort public beta.